**Q: For a "what's live" report on our Claude Enterprise plugins, is `latest_version_id` good enough?**

No, report `served_version_id`. That field identifies the version that members are served, whereas `latest_version_id` identifies only the newest one stored. They often match, because `served_version_pinned` is `false` by default and the served version then normally follows the newest. They differ while a new version waits for its content scan, and they can differ on a plugin pinned to an earlier version. With the Python SDK and an Enterprise Admin API key carrying `read:plugins`:

```python
client = anthropic.Anthropic()

plugins = client.organization.plugins.list(owner_type="organization", limit=20)

for plugin in plugins:
    print(plugin.name, plugin.served_version_id, plugin.latest_version_id)
```

The Plugins API serves Claude Enterprise organizations only, not Claude Console organizations or those with HIPAA readiness enabled.